**Header types for a hand-written client**

A game studio's tools engineer, Keiko, is adding a button to an internal dashboard that starts an agent deployment immediately. She is defining the types for her request wrapper and needs to know which Anthropic-specific headers the call accepts and whether each one holds a single value or a list.

The call she is wrapping is Run Deployment Now, a beta endpoint of the Claude API at `POST /v1/deployments/{deployment_id}/run`. It accepts three headers, each marked optional:

- `anthropic-version`, a string.
- `anthropic-beta`, an array of AnthropicBeta values.
- `anthropic-workspace-id`, a string.

Keiko therefore models the version and the workspace identifier as single strings and the beta header as a list. Anthropic's example requests set `anthropic-version: 2026-10-21` and `anthropic-beta: managed-agents-2026-04-01`, and the Claude Platform on AWS example also sends `anthropic-workspace-id`.